In her second week at an agency, Priya has finished a change to a client's checkout page. The project has written conventions she has not yet memorized, and she would rather catch her slips before a senior colleague does.

For a general pass, the PR Review Toolkit plugin offers `code-reviewer`, an agent that reviews code against project guidelines. It checks compliance with the project's CLAUDE.md file, style violations, bugs and code quality issues. The plugin lists three moments to use it: after writing or modifying code, before committing changes, and before creating pull requests. Priya is about to commit, so the last of these phrases fits:

```
"Review my recent changes"
"Check if everything looks good"
"Review this code before I commit"
```